Panes in a Claude Desktop Code tab session can be arranged side by side. The chat, diff, browser, terminal, and file editor each have a pane that can be placed this way. A side question is another feature of the session: it draws on the session's context to answer something you ask, and it does so without derailing the session.